Plaintext advisors are the advisor models in Claude Managed Agents (beta) whose advice a client can read. `claude-opus-4-8` is one, and it is valid only when the agent's own model is `claude-opus-4-8` or below. Agents on Claude Opus 5 and later, Claude Sonnet 5.5 and later, Claude Fable 5.1, Claude Fable 5.2, Claude Mythos 5.1 or Claude Mythos 5.2 pair only with redacted advisors, which send clients `[{"type": "redacted"}]`. Readable advice is unavailable for those agents.